A data engineer estimating storage for trace records sees a byte cap listed for one destination and asks what, exactly, counts toward it. His agents call tools that return large outputs, and he wants to know whether those are included.

They are. In the Anthropic Terraform provider's `anthropic_telemetry_destinations` data source, the cap is `items.traces.max_content_bytes`, the most bytes of content that one exported span can contain. "Content" here has a specific meaning: model prompts and responses, and tool inputs and outputs.

A large tool result therefore falls under the limit just as a long prompt or model response does. The API shortens longer content to the configured size before delivering the span. If the attribute is `null`, only the API's maximum applies.